The Twelve Data connector for Claude includes tools for funds and reference data, plus two whose names refer to authentication and API usage. Its Claude marketplace listing shows these five identifiers among the connector's 24 tools:

```
get_etf_data
get_mutual_fund_data
get_reference_data
auth_status
get_api_usage
```

The first three are the fund and reference tools, and `auth_status` is the only one of the five without a `get_` prefix.